An engineering trade study can come out inverted with no warning if it treats a lower-is-better measure, such as mass or cost, as though higher were better, or makes the reverse mistake. The variant manifest contract in the claude-for-manufacturing plugin identifies this risk and notes that the inversion happens silently. Since some criteria reward low values and others reward high ones, every criterion needs its own setting, which the contract calls criterion direction.